Seating charts at a wedding planning agency depend on a guest lookup tool written in Go. The developer wants two upgrades: letting code run by the code execution tool call the lookup, and attaching sample arguments to its definition. He assumes both mean moving everything to `client.Beta` types.

Neither does. On the Claude API these features are programmatic tool calling and tool input examples, and in the Go SDK both are plain fields on `anthropic.ToolParam`, with no beta namespace and no header. `AllowedCallers` is a `[]string`, and `InputExamples` is a `[]map[string]any`.

```go
AllowedCallers: []string{"code_execution_20260120"},
InputExamples:  []map[string]any{{"guest_name": "Ana Ruiz"}},
```

The existing `client.Messages.New` call stays. A tool that sets `AllowedCallers` has a companion requirement: declare `CodeExecutionTool20260120Param` beside it in the same `Tools` list.